Every month a market researcher turns survey results into a written report with a coworker and then builds a deck for the client. She has seen short demonstrations of single tasks, but she wants to watch an AI model carry one job from raw numbers to a finished presentation.

Anthropic's "Opus 5.5 for Work" webinar, available on demand, includes that kind of walkthrough. It works through a real project with Claude Opus 5.5 in three stages. The project begins with data analysis, moves on to writing a doc with a teammate, and ends with presenting it in slide format. The order matches her monthly routine, and the middle stage involves a second person, as her own reports do. The walkthrough belongs to a session in which Anthropic's team shows practical use cases for Opus 5.5.